**A plugin path with a space in it**

Grace publishes a Claude Code plugin with a bundled Python checker. A user whose install path contains a space reports that the checker can't be found, and Grace has been adding escaped quotes by trial and error.

Her checker runs as a command hook, which always needs a `command` field. Adding the optional `args` list switches it to exec form. Claude Code then resolves `command` as an executable on `PATH` and spawns it directly, with no shell. Each `args` element becomes one argument exactly as written, and path placeholders such as `${CLAUDE_PLUGIN_ROOT}` are substituted into `command` and `args` as plain strings.

```json
{
  "type": "command",
  "command": "python3",
  "args": ["${CLAUDE_PLUGIN_ROOT}/scripts/check.py"]
}
```

Set `args` whenever a hook references a path placeholder, because no quoting is needed.